Managing files in the Claude Files API involves more than uploading them: a Java application may need to enumerate files, look up one file's metadata, download a file or remove it. The Anthropic Java SDK (2.56.0 or later, no beta header) covers these jobs on `client.files()`. Enumeration is `.list()`, metadata lookup is `.retrieveMetadata(String fileId)`, downloading is `.download(String fileId)`, and removal is `.delete(String fileId)`.